**What happens after "I'd have scored that one lower"**

While reviewing trial grades for a Claude-powered email drafter, the product's owner objects to just one score. The objection can't be waved through as an outlier. The grading criteria get reworked, and the owner is shown new cases scored under the revision, as many rounds as it takes for both judgments to match. Even then, approval is not assumed: the owner has to say yes to the finished criteria. Until that has happened, the eval's rubric does not count as ready.